**Q: After my code finishes a memory write without problems, what text goes back to Claude? Is plain "OK" enough?**

Claude reads whatever your `tool_result` contains, so custom text is allowed, but the Claude API memory tool (`memory_20250818`) has a recommended success string for each write command. In Python:

```python
SUCCESS = {
    "create": "File created successfully at: {path}",
    "insert": "The file {path} has been edited.",
    "delete": "Successfully deleted {path}",
    "rename": "Successfully renamed {old_path} to {new_path}",
    "str_replace": "The memory file has been edited.",
}
```

Fill the placeholders from the command's input. The `str_replace` response needs one more piece: follow the sentence with a snippet of the edited file, with line numbers. Its message is also the only one of the five that names no path.